**Limiting how often the advisor gets called**

*My executor model might go back to the stronger model over and over within one request. Does the Claude API let me put a ceiling on that?*

Set `max_uses` on the advisor tool definition. The advisor tool (beta) lets the executor, the request's main model, consult a more capable advisor model, and this optional field caps the number of those consultations per request:

```json
{
  "type": "advisor_20260301",
  "name": "advisor",
  "model": "claude-opus-5-6",
  "max_uses": 2
}
```

That definition allows two consultations in the request. The field counts consultations, not their length. To limit how much the advisor outputs on each call, use the separate `max_tokens` field on the same definition.